`user.id` is the attribute on Claude API spans that identifies the end user behind a request. You set it by sending a baggage entry with the key `user.id` and your end user's ID as the value. Baggage, in OpenTelemetry, is a set of key-value pairs held in a request's W3C `baggage` header. The value should be opaque, such as `4f2a`. To protect user privacy, the API drops any `user.id` with an email address in it.